**How do I see why a Managed Agents turn ended?**

Read `anthropic.session.turn.stop_reason` on the `anthropic.session.turn` span, which the Claude API emits through OpenTelemetry for Managed Agents sessions. The value is copied from `stop_reason.type` of the `session.thread_status_idle` event; `requires_action` is one example. Because it comes from the idle event, the attribute is missing whenever the thread didn't go idle, so don't assume that every turn span carries it. Failures are recorded separately. When a turn fails, the span's `error.type` attribute holds the `error.type` of the `session.error` event that ended the turn.